A deputy general counsel wants to know what report will reach his desk after an AI first pass over withheld documents. The output template of the privilege-log-review skill, in Anthropic's claude-for-legal litigation-legal plugin, opens with the applicable rule and its pinpoint cites, marked `[UNCERTAIN — verify currency]`. It then counts entries by state: ✅ confidently privileged, ✅+⚠️ kept and flagged, and ❌ recommended for removal.

The body has four main parts:

- a table of flagged entries with the issue, evidence for privilege, evidence against and the question
- a table of recommended removals, which are recorded but not executed
- a count of privileged entries, with the list available on request
- pattern observations on repeating issues, over-designation and description problems

Near the end, the template states: "Attorney must review all ⚠️ and ❌ before any action."